An administrator of a Claude Enterprise organization who wants to see members' progress in Claude Academy courses from the command line can run this request:

```bash
curl https://api.anthropic.com/v1/organizations/academy/enrollments \
    -H 'anthropic-version: 2026-10-21' \
    -H "Authorization: Bearer $ANTHROPIC_API_KEY"
```

With no query parameters, it returns up to 20 enrollments, newest first by `created_at`. The command calls the Claude API's beta List Academy Enrollments endpoint, which accepts an Admin API key carrying `read:academy`. Claude Platform (Claude Console) organizations cannot call it, and neither can organizations that have HIPAA readiness enabled.